**Document-level retrieval for large files**

Large documents, and tasks where finding precisely the right information is crucial, are the two scenarios in which a document-level form of Retrieval-Augmented Generation (RAG) particularly gains over traditional RAG. A collection of long sublease agreements that must be searched with Claude is one such case. The method generates a summary for every document and scores those summaries for relevance to the query. The Claude Cookbook's "Summarization with Claude" guide, published August 7, 2024, names this advanced approach Summary Indexed Documents.